**Cap replacement compared with budget removal**

A new `max_list_cost` and `"budget": null` are the two budget updates for a Claude Managed Agents (beta) session created with a budget, and they differ in what is left afterward. Replacing `max_list_cost`, an amount in cents ("500" is $5), leaves the session with a cap. The new value must be strictly greater than the list cost already consumed. Passing `"budget": null` removes the budget and is one-way: it can't be added back later. Either update resumes work that paused at the cap.